**Paying for a customer's requests yourself while they are disconnected**

Your organization can keep a customer's service running after their Linked billing connection ends, as long as it takes on the cost. Trying to charge the customer fails: such a request gets `403 user_profile_billing_not_authorized`, and if it carries the customer's access token it can get `401 authentication_error` instead. Error handling for this beta feature of Claude Platform OAuth should allow for both codes. The setting that moves the cost to you is `bill_to: "self"`.